A developer who finds that an agent reasons too lightly at each decision is facing a per-step problem, while one whose agent does too much work overall before finishing is facing a whole-loop problem. On the Claude API these have separate, complementary controls. Per-step thoroughness is set with the effort parameter. The overall amount of work across the agentic loop is capped with a task budget, a beta feature (header `task-budgets-2026-03-13`) on models such as claude-sonnet-5-5.